**Q: Does policy-monitor in privacy-legal say where its suggested text goes, even if our policy has no fitting section?**

Yes, on both counts. The policy-monitor skill of the privacy-legal plugin (anthropics/claude-for-legal) tells Claude that, when drafting suggested privacy policy language, it should always say which section to add it to. If the right section doesn't exist, Claude is told to say so and suggest creating it. The output templates carry a slot for the placement, as in the direct query format used for a proposed new practice:

```markdown
**Suggested language:**
> *Add to [section]:*
> "[Drafted text]"
```

The sweep report uses similar lines: "Add to [section name]" for REQUIRED gaps and "Add to / update [section]" for ADVISABLE ones.